The prefixes `mcp__` and `ant__` are reserved in Claude Managed Agents (beta), so the `name` of a custom tool, a tool run by your own code, cannot begin with either one. The `name` also cannot match a built-in agent tool such as `bash` or `read`. Both restrictions apply to MCP server tools wrapped as custom tools in a self-hosted sandbox, and a colliding tool needs a new name.